`"speed": null` on a `fallbacks` entry makes that entry's attempt run at standard speed and be billed at standard prices. The setting matters because an attempt that runs in fast mode follows fast mode pricing instead. The `fallbacks` field belongs to server-side fallback, a Claude API feature in beta that retries a refused request on another model and bills each attempt by the model that ran it.